**Getting Claude to act in a service that is already connected**

Suppose a person has connected Linear and wants Claude to file an issue in their workspace from a prompt like "Create a new issue for the login bug." The service is enabled per conversation with a toggle, after which Claude draws on it where relevant. That toggle is reached by typing "/" or clicking "+" at the chat's lower left and hovering over "Connectors." A connection made on Claude or Claude Desktop carries over to mobile: it shows up the next time the person logs in on Claude for iOS or Android.